A game studio has three kinds of repositories: build scripts that change constantly, ordinary gameplay code, and a networking layer where mistakes are painful. Tomás, its Claude Ship admin, wants to know how much scrutiny he can get from Claude on pull requests and what he gives up for it.

Claude Code Review offers three review levels:

* **Quick** is a lighter pass. It is the fastest level and has the lowest cost.
* **Standard** balances depth, speed, and cost, and it is the default level.
* **Deep** is the most thorough pass. It takes the longest and costs the most.

Tomás can set one of these as the organization default in **Organization settings > Claude Ship** and override it per repository. For his studio, Quick suits the build scripts, Standard covers gameplay code without any change, and Deep fits the networking layer if he accepts longer waits and higher cost.